Priya reviews pull requests for a payments team and signs off on which outside tools the team's AI coding sessions can reach. Her habit is to open the one config file in the repository, read the list, and approve it. Then a teammate's session calls a tool she has never seen.

In Claude Code, `.mcp.json` defines only project-scoped Model Context Protocol (MCP) servers, and it can be checked into source control. A session can load more than that file lists. Servers at other scopes and claude.ai connectors are configured outside the repository, and plugins can add servers as well. Priya can keep reviewing `.mcp.json` for the project's shared servers, but she should not treat it as the full inventory of servers a session can load.